SECURITY.md, the security policy of the Anthropic SDK for Rust in the anthropics/anthropic-sdk-rust repository, includes a table under the heading "Supported versions". The table has two columns, Version and Supported, and a single row. That row gives the version as "latest" and marks it "Yes", so the latest version is the only one listed as supported.